Claude's Batch API gives a 50 percent discount on both input tokens and output tokens in exchange for asynchronous processing. It is built for large volumes of requests. On Claude Sonnet 4.6, for instance, the standard prices of $3 input and $15 output per million tokens become $1.50 and $7.50. Fast mode, Claude's premium option for higher output speed, is not available with the Batch API.